**When HIPAA eligibility is a requirement for a Claude workload**

If HIPAA eligibility is required, pairing a fast executor model with a stronger model for mid-generation planning is not available on those terms. It can be tempting to reason from retention: the feature is eligible for zero data retention (restricted for Covered Models, for example Claude Opus 5.6) and stores nothing server-side after the response. Neither point alters the outcome. The feature, Claude Platform's beta advisor tool used through `/v1/messages`, carries the HIPAA status "Not eligible".